The lead of a team running a warehouse inventory assistant on the Claude API approved money for speed testing. When the findings arrive, she wonders whether the criteria for picking a winner were chosen after seeing the numbers, and how much of the money is gone.

A measured latency search, where many changes are compared on an eval, answers both questions in its report. Early in the search, at the stage where the baseline (the current setup) is run and the plan is priced, five decision rules are written down. The report adds a section to the standard latency-optimization report called "the rules written beforehand". It gives those rules together with the budget approved and what was spent.

Her engineer copies the rules into that section and places the approved measuring budget beside the actual spend, so the lead can check the choice and the bill in one place.